A greenhouse controller lets `claude-sonnet-5-5` call the app's own tools for vents and sprinklers, plus server and MCP tools. A turn is left unfinished with no usable token, and the developer plans to send a simple "please continue".

With Resumable Messages on (Claude API beta, header `resumption-2026-10-08`), the turn's tool blocks need tidying before that message goes out.

First, open the new `user` message with a `tool_result` for each `tool_use` block. Skipped calls are the exception and get none. Second, take out each `server_tool_use` or `mcp_tool_use` block that lacks a result, unless it's skipped.

Refusals change the first step. If the turn ended in a refusal, the controller must not run the calls, so no vent opens and no sprinkler starts. It sends error results for them instead.